**Return types of Get Session Resource**

Get Session Resource returns one of three object types. The endpoint is part of the Managed Agents beta in the Claude API and is called with `GET /v1/sessions/{session_id}/resources/{resource_id}`. The possible types are:

- `BetaManagedAgentsGitHubRepositoryResource`
- `BetaManagedAgentsFileResource`
- `BetaManagedAgentsMemoryStoreResource`

A single response holds one of these objects, so the same route serves GitHub repository, file and memory store resources.